**`iconv`, `Get-Content`/`Set-Content -Encoding`, and `LC_ALL=C sed` after a Claude Code encoding error**

These are the shell commands that Claude Code's `File is not valid UTF-8` message suggests for a text file. `iconv` and PowerShell's `Get-Content`/`Set-Content -Encoding` read and write the file in its own encoding. For damaged UTF-8, the message points to a command that works on bytes, such as `LC_ALL=C sed`. Letting Claude make the change this way, with a command that keeps the file's other bytes, preserves the current encoding.